**I was about to register a fresh SSO application for the web console on self-hosted Claude Managed Agents. We already have one for terminal logins. Anything I should know first?**

Skip the new registration. The console signs people in through the application that you already registered so developers can log in from a terminal.

What deserves your attention is the issuer entry in the single sign-on setup. The console compares each token with just the first entry of `audiences` there, not with the whole list. If the list holds several values, move the terminal-login application's audience to the top position.